**I switched to a fine-grained GitHub token, and now the MCP Registry only lets me publish under my personal namespace, not our org's. What did I miss?**

Check two settings on the token. First, a fine-grained Personal Access Token needs the **Organization permissions → Members → Read-only** permission, the counterpart of `read:org` on a classic token. Without it, the MCP Registry gives you your personal namespace only, which matches what you're seeing. Second, a fine-grained token is tied to a single resource owner, so it has to be created for the organization you're publishing to. You must also be an Owner of that organization, since the registry verifies that role before granting its namespace. No repository permissions are needed. Note that the registry is in preview.